How does Anthropic learn that the AWS account in an Enterprise Frontier Safeguards (EFS) platform application on Amazon Bedrock is really the applicant's? AWS confirms it. For that, the company, which serves Claude to its own end customers, prepares a role whose permissions cover both `sts:GetWebIdentityToken` and `sts:TagGetWebIdentityToken`, and it runs one command before the application begins:

```bash
aws iam enable-outbound-web-identity-federation
```

The mechanism that this command turns on is outbound identity federation.